# Study questions: background work in Claude Code 2.1.285

These questions cover three changes from the Claude Code release dated September 29, 2026.

**Can a shell command run in the background indefinitely?**
No. Version 2.1.285 gave background Bash and PowerShell commands a time limit. A command started with `run_in_background` stops when its `timeout` runs out. The default is 30 minutes and the highest value is 2 hours.

**Does Claude find out when the limit ends a command?**
Yes. Claude receives a notification when a background command is stopped for this reason.

**A build takes 50 minutes. What does it need?**
It needs a `timeout` above the 30-minute default. A three-hour job cannot finish as one background command, because it exceeds the 2-hour maximum.

**Where did Claude Code's own background tasks go in `/tasks`?**
The `/tasks` list was changed to collapse the background work that Claude Code runs for itself into a single row labeled "System tasks". Pressing Enter on that row shows the individual tasks.

**Can a background session turn on Auto-memory?**
It cannot. The `/memory` command was changed so that Auto-memory can't be enabled from a background session, nor from a session that one of Claude Code's own tools started. Disabling it from either kind of session continues to work.